**Where regulatory-legal records how it monitors regulators**

A regulatory monitor needs a written record of which feeds it reads, how often it checks them and who decides whether to comment on a proposed rule. In Anthropic's claude-for-legal repository on GitHub, the regulatory-legal plugin keeps six such items together: free feeds, paid feeds, manual entry, comment tracking set to Enabled or Disabled, a default owner for comment decisions, and a daily or weekly check cadence. They sit under the heading `## Feed configuration`, a template block that the `/regulatory-legal:cold-start-interview` skill adds to the config.